**Can Claude Code do the boring chores, like commits and installs, or does it just write code?**

*Honestly, half my day is setup and git housekeeping rather than programming.*

Yes, Claude Code can take on routine development tasks beyond writing code. You can ask it to:

- Set up a project environment and install the dependencies.
- Stage and commit your changes with descriptive commit messages.
- Run your test suites and interpret the results.

For example, after finishing a change you could ask Claude to run the tests, explain the results, and then stage and commit the work with a message that describes it. These chores fit its design as a partner for the whole project lifecycle, from initial setup to maintenance.